Sam hosts a remote MCP server for a transit app and publishes a JSON document describing its URL, headers and protocol versions. After a proxy change he inspected the response headers by eye and missed a gap. That document is a Server Card, and the MCP Inspector CLI checks its hosting without connecting to the server:

```bash
mcp-inspector --cli --method server-card/check https://example.com/mcp/server-card
```

Exit `15` (`server_card_check_failed`) means a hosting check failed, such as an unreachable card, a schema error or missing CORS headers. The report prints first. Warnings, such as plain HTTP or a wrong media type, don't fail the run.

One trap matters in CI: a `400`, `404`, `405`, `406` or `410` means no card is offered, the remaining checks are skipped and the run exits `0`. Sam therefore reads the report too, to catch a missing card or mistyped URL.